Effort, on a Claude API request, sets how many tokens the model spends on its work. That spending covers three things: thinking, reply text and tool calls. The split among the three is not fixed, since it differs from one Claude model to another. Effort also reaches beyond a single response. In an agent loop, where the application calls the model repeatedly until a task is done, a different effort level usually changes how many calls the task takes.